**Status flipped to "ended", so I marked the whole Claude batch as a success in our tracker. Then some outputs were missing. Bug?**

No bug. In the Claude Message Batches API, a `processing_status` of `"ended"` tells you that the batch is complete, not that every request in it worked. For totals, read the counts on the batch. In TypeScript, with `client` from `new Anthropic()` and `messageBatch` from `client.messages.batches.create()`:

```typescript
const batch = await client.messages.batches.retrieve(messageBatch.id);
console.log(`Succeeded: ${batch.request_counts.succeeded}`);
console.log(`Errored: ${batch.request_counts.errored}`);
```

To find out what happened to a specific request, go through `client.messages.batches.results(messageBatch.id)` and read `result.result.type` on each item. Its value is `"succeeded"`, `"errored"`, `"canceled"` or `"expired"`.